A dropdown in a construction company's admin page offers four choices for how Claude joins Slack conversations. The developer passes the selected text straight through, as in `"reply_mode": "mention_only"`, and every save fails with `400`.

The Claude Tag API (beta, Claude Enterprise organizations only) takes the reply mode as an object whose `type` field names the mode. For Update Slack Channel, the correct shape is:

```json
{"settings": {"reply_mode": {"type": "mention_only"}}}
```

The known types are `automatic`, `mention_only`, `always_awake` and `thread`. Three malformed forms return `400`, whether they go to a channel or a workspace: a string, an object with no `type`, and an object with an unknown `type`. The fix is to wrap the dropdown's value in `{"type": ...}` and keep the values to those four. A well-formed mode must still go to a channel, since workspaces don't store one.